Kwame's team is comparing hosting providers for webhook-started agent sandboxes in Anthropic's claude-quickstarts repository. He already set things up for one provider and wonders whether trying the Vercel demo means creating the agent and environment again.

It does not. The five webhook-started providers share one directory, `managed-agents/self-hosted-sandboxes/webhook-demo/`, so the one-time setup runs once whichever of them gets deployed. From that directory:

```sh
ant apply .
```

The `ant apply` command reads the agent definition from `agents/webhook-demo.md` and the environment from `environments/webhook-demo.yaml`. It shows the plan first and creates the self-hosted environment and the demo agent only after approval. Their IDs are recorded in `claude-lock.json`. Since Kwame has already run it, he can skip this step and move on to the Vercel deploy using the environment ID stored in that lockfile.